"Still available: 4,200 chats" says the storage widget at a bakery franchise, and the number looks far too high. Its formula is chats created minus chats deleted, both counted from the Compliance API Activity Feed, the event log of an organization's Claude activity.

The subtraction misses a whole class of removals. Content removed by the organization's retention policy leaves no deletion record: the feed writes no `claude_chat_deleted` for a chat, no `claude_project_deleted` for a project, and no `claude_published_artifact_deleted` for a published artifact. An item with no `*_deleted` activity may therefore be gone already, and the widget cannot label it as existing on that basis.

An admin's edit to the policy itself is recorded, as a `data_retention_periods` update in `claude_organization_settings_updated`.